**Translating a Ruby Claude agent into PHP. Can I keep the trick of editing the tool results the runner already added?**

That technique doesn't carry over, because the two beta tool runners work in opposite directions. Ruby lets the runner append the results and then has you mutate them in `runner.params[:messages]` before the next request, setting `block[:cache_control] = {type: "ephemeral"}` on each `tool_result` block.

PHP has no callback for changing the generated block. You take over the append: run the tool yourself, build the `tool_result` array with `'cache_control' => ['type' => 'ephemeral']`, and call `pushMessages()` with the assistant message and your results. That call makes the PHP runner skip its automatic append for the turn. Either route puts the prompt caching marker on the `tool_result` block itself.